When designed helical miniproteins outscore every known PD-L1 binder in predicted interface confidence, tighter binding is the wrong conclusion. Three effects are at work: ESMFold2 and Protenix are surest of idealised de novo proteins folded from a single sequence and least certain of antibody loops and natural domains; leaving the binder without an alignment tilts the score toward de novo proteins; and designs chosen with these programs score well on them by construction. Anthropic's Binder Gauntlet back-tests page says this outcome should be expected and warns against reading it as affinity.